**Safety Case and Transcript storage**, an Enterprise Frontier Safeguards (beta) workspace setting, may offer the choice **Not copied to your storage** on Claude Platform. Selecting it lets you save only **Sealed Safety Data storage**, the setting that picks the customer-owned Amazon S3 bucket for the workspace's Sealed Safety Data. If the page doesn't offer that choice, contact your Anthropic account team.